**Onboarding memo: looking after the `tools` array**

Welcome to the agent team. You'll be maintaining the code that builds the `tools` array for our Claude API requests. We use the tool search tool, which lets Claude discover tools marked `defer_loading: true` on demand. Four habits prevent most trouble.

First, leave the search tool undeferred. If a loop stamps `defer_loading: true` on every entry, search tool included, the API returns HTTP 400 with an `invalid_request_error`: "At least one tool must have defer_loading=false. All tools cannot be deferred." The search tool's entry should look like this, with no such field:

```json
{
  "type": "tool_search_tool_regex_20251119",
  "name": "tool_search_tool_regex"
}
```

Second, define everything that can be discovered. A `tool_reference` block points to a tool by name. If that name is missing from `tools`, you get the other 400, with a message of the form "Tool reference 'unknown_tool' not found in available tools". Each discoverable tool needs a complete entry with `name`, `description` and `input_schema`, plus `defer_loading: true` to keep it out of context until found. Both of these errors stop the request from being processed at all.

Third, don't shrink the array mid-conversation. After Claude finds two tools, it is tempting to send only those two. The next request should carry the same array as before: the search tool plus every deferred definition.

Fourth, remember that MCP tools follow a different rule. For servers reached through the MCP connector, `defer_loading` belongs on the `mcp_toolset` entry and not on individual tool definitions. Put it in `default_config` to cover a whole server, or in `configs` to choose per tool.